To teach his coding assistant about Claude, a Java developer on a ferry-timetable app pastes long stretches of reference text into every conversation. Most of it concerns other languages, and it crowds out his own code.

The `claude-api` skill replaces that habit. It is an open-source Agent Skill, bundled with Claude Code, that supplies Claude with detailed, current reference material for two surfaces: the Messages API and Claude Managed Agents (beta). Both are covered in Python, TypeScript, C#, Go, Java, PHP, Ruby, and cURL.

Context stays efficient through progressive disclosure, meaning that Claude loads only the documentation relevant to the project's language, the surface, and the specific task. When he asks for a streaming timetable chat in his Java project, Claude loads material for Java, the Messages API, and streaming. The Ruby and Managed Agents material stays out.